A language-tutoring service keeps notes for its tutor agent on Claude Managed Agents (beta). To save effort, an engineer configured the HTTP client to attach both beta values the project uses to every outgoing request. The calls that manage the stored notes now come back with a 400 error.

Those calls go to memory store endpoints, reached in the Python SDK as `client.beta.memory_stores.*`. They use their own beta header in place of `managed-agents-2026-04-01`:

```
anthropic-beta: agent-memory-2026-07-22
```

Sending both beta headers on a memory store request returns a 400. The fix is to choose the header per endpoint: `agent-memory-2026-07-22` alone for memory stores, and `managed-agents-2026-04-01` for agents, environments, sessions, vaults, deployments and deployment runs. The SDK sets the right value automatically, so code that goes through it needs no global override.